An unattended Claude Managed Agents run still has to respond when a tool call pauses for approval, which can happen under the `auto` permission policy. Approving everything that pauses should never be the application's rule. If no person is watching, the Ruby SDK event loop (beta namespace) sends a `user.tool_confirmation` event whose `result` is `deny`.

```ruby
if event.evaluated_permission == :ask
  client.beta.sessions.events.send_(
    session.id,
    events: [{type: "user.tool_confirmation", tool_use_id: event.id, result: "deny"}]
  )
end
```